**Which model is doing the work?**

Olga keeps the inventory of AI tools at an engineering consultancy. Filling in the entry for the automated vulnerability scanner, she needs to write down which model runs it and whether staff can prompt that model themselves.

For Claude Security, in beta on Enterprise plans, the entry has three parts. Scans are powered by a Claude Mythos model, and users receive the findings without direct access to that model. Certain subcomponents may use other models when Mythos-class reasoning is not required, for example to enumerate a project directory. Each project also has a chat with Claude, and that chat uses a model the team picks from the ones the organization allows. Olga therefore records that staff get the Mythos model's findings only, while conversation in a project happens with the team's chosen model.